`Enter` on a row of the **Recently blocked** tab, followed by `Esc`, approves that action for later. The tab is part of the `/permissions` dialog in Claude Code's terminal interface and holds actions that the auto mode classifier blocked. After this sequence the row leaves the tab, and Claude may retry the action following your next message once it finishes. One exception applies: if you also pressed `r` on a different row, the `Enter` row stays on the tab.